**Q: I assumed CREparser's validation tool exists only for lease abstracts, and that the letter-of-intent and consent features just display results. Is that so?**

No. The tool list for CREparser Lease Abstraction, a connector in the Claude marketplace, has three pairs, each with a validate tool and a show tool:

```
lease_validate_abstract    lease_show_abstract
loi_validate               loi_show
consent_validate           consent_show
```

The prefixes match the three kinds of work the listing describes: lease abstracts, checks of a letter of intent (LOI) against a signed lease, and landlord-consent sweeps across a portfolio. Note that the naming pattern differs slightly. The abstract tools put the verb in the middle, as in `lease_validate_abstract`, while the LOI and consent tools end with the verb, as in `loi_validate` and `consent_show`.